Priya builds a budgeting assistant that lets Claude run Python on a customer's spending figures. She rebuilds each conversation from her own database, and her serializer assumes that every code run comes back in one shape.

The Claude Messages API (`POST /v1/messages`) handles multi-turn conversations statelessly, so her application supplies the earlier turns in `messages`. The outcome of a code execution tool call sent back in a user message is a `code_execution_tool_result` content block. It has a `tool_use_id` string, an optional `cache_control` and a `content` object. That object has one of three types: `code_execution_tool_result_error`, `code_execution_result` or `encrypted_code_execution_result`. Priya's serializer should read `content.type` first and keep a separate path for each.

```json
{
  "type": "code_execution_tool_result",
  "tool_use_id": "srvtoolu_01Example",
  "content": {
    "type": "code_execution_tool_result_error",
    "error_code": "unavailable"
  }
}
```